**Naming and recording each test case of a skill**

A test case (an eval) should have a name that describes what it is testing, not just "eval-0", and its directory should use the same name. That name is stored as `eval_name` alongside three other fields:

```json
{
  "eval_id": 0,
  "eval_name": "descriptive-name-here",
  "prompt": "The user's task prompt",
  "assertions": []
}
```

The `assertions` list may start out empty. New or modified prompts in an iteration call for a fresh file in every new eval directory, with no assumption that earlier iterations' files carry over. The skill-creator skill in the anthropics/claude-plugins-official repository names this per-test file `eval_metadata.json`.